On a memory version, an immutable snapshot in a Claude Managed Agents memory store (public beta), `operation` states what kind of mutation occurred. The possible values are `"created"`, `"modified"` and `"deleted"`. The field also works as a filter on `memory_versions.list`, so a listing can be limited to one kind of change. This Python SDK loop prints only the versions that record modifications:

```python
for v in client.beta.memory_stores.memory_versions.list(store.id, operation="modified"):
    print(f"{v.id}: {v.operation}")
```